**Q: Our alerts channel is a firehose of bot posts. How does claude-tag-oncall decide which ones get a response?**

Alerts monitoring, which is part of the plugin's `incident-investigate` skill, is a standing sorting layer for monitoring channels where other systems post alerts. It treats alerts differently by kind. Real signal gets an investigation in the alert's own thread. Repeats, twins and storms are folded into one thread. Flapping and stale alerts get flagged, but Claude never clears them. Recovery notices and feed chatter get silence, meaning Claude posts nothing in response. So if the same alert fires many times during a storm, the claude-tag-oncall plugin keeps the discussion in a single thread.